Claude's NPI Registry connector accesses provider data that includes self-reported information from enrollment records in NPPES, the CMS National Plan and Provider Enumeration System. Examples are legal business names, practice locations, NUCC healthcare provider taxonomy classifications, state licensing information, mailing addresses and optional health information exchange endpoints. Since the licensing information comes from the provider, it does not prove that a license is active.